**Where do I say which hosts an environment-variable credential's secret goes out to?**

That's the job of `networking`, an optional attribute inside `auth.environment_variable` on the `anthropic_beta_vault_credential` resource of the Anthropic Terraform provider. It sets the outbound hosts on which the secret value is substituted and has two nested options, `limited` and `unrestricted`. The `limited` option carries an `allowed_hosts` list naming destination hosts. Don't confuse it with the sibling attribute `injection_location`, which governs where inside the request, body or header value, substitution may happen.